An in-car trivia companion starts reading a reply aloud while it is still being generated, limits its length, and cuts it off at the marker `END`. The developer wonders how much of this OpenAI SDK code must be rewritten to try Claude.

Very little changes with Anthropic's OpenAI SDK compatibility layer. Both `stream` and `stream_options` are fully supported, as are the two length fields, `max_tokens` and `max_completion_tokens`. The `stop` field works with every stop sequence that is not whitespace, so `END` is fine, while a bare newline is outside what is covered. The `model` field must hold a Claude model name such as `claude-opus-5-6`. The client also needs `base_url="https://api.anthropic.com/v1/"` and a Developer API key from the Claude Console in place of the OpenAI key. If that key is a personal or service account key scoped to the organization, every request also sends the `anthropic-workspace-id` header.